When neither the request nor its workspace says where the model should run, Claude Platform on AWS may send the inference to any Anthropic-operated data center in the world, and it bills the call at standard pricing. Both conditions have to hold: the request carries no `inference_geo` parameter, and no `default_inference_geo` is configured on the workspace. If a workspace default exists, it is used instead. The geography that results from setting neither one is called Global, with the value `global`.